Three people at an orthodontic imaging company want proof that the healthcare agreement with Anthropic was accepted: the CTO, the operations lead, and a lawyer at an outside firm. The CTO's company address was used to set up the account, and the developer expects to add the others afterward.

On Claude Models on Google Cloud (Anthropic managed), Anthropic emails the acceptance record for its Business Associate Agreement (BAA) to the account setup address. One more address can receive a copy, provided it is entered before accepting and is in the same domain as the setup address. The operations lead qualifies; the outside lawyer doesn't. Had the setup address been with a public email provider, no second address would be allowed at all.

If any workspace has a customer-managed encryption key, the email might not come, so download the BAA from the **HIPAA compliance** card.